How much will it cost to move a Claude Team plan from monthly to annual billing? An Owner or Primary Owner sees that figure before committing to the change. After the switch is started from the Billing settings or from /upgrade, the total for the upgrade is shown on the confirmation screen.